**Turning a failed Zoom response into a thrown error**

One function can handle both outcomes of a Zoom REST API call. A successful response yields its parsed JSON. A failed one, where `response.ok` is false, has its body parsed into `error` and its HTTP status logged. Any validation entries are printed before an Error built from the code and message is thrown:

```javascript
if (error.errors && Array.isArray(error.errors)) {
  error.errors.forEach(err => {
    console.error(`- Field "${err.field}": ${err.message}`);
  });
}

throw new Error(`${error.code}: ${error.message}`);
```

The Zoom plugin's common-errors reference, in Anthropic's knowledge-work-plugins repository, names this pattern `handleApiResponse(response)`.